**Q: We run several Claude organizations and I'm tired of hunting for SSO settings inside one org's admin page. Is there a single place for company-wide settings?**

Yes, if you're on an Enterprise plan. Centralized management, available in beta on Enterprise plans, gives your parent organization (the level that represents your whole company) its own admin console at admin.claude.com. Company-wide settings live there: single sign-on (SSO), directory sync through SCIM, verified domains and groups.

Controls such as SSO, directory sync and domain verification already applied at the parent level, but you reached them through the admin settings of a child organization, meaning one of your individual Claude organizations. After you enroll, parent owners and admins manage them once, for every organization, from the parent console.